**Q: We have organization-wide Slack defaults for Claude Tag. When I read one workspace through the API, am I seeing its own values or the combined result?**

That depends on `include_inherited`. By default, Get Slack Workspace in the Claude Tag beta API returns in `settings` what the workspace itself stores, and a null setting is one that the workspace does not set and inherits. For the values that apply once the organization's Slack defaults are taken into account, send:

```
GET /v1/organizations/claude_tag/slack_workspaces/{id}?include_inherited=true
```

This form fails with 503 if a settings level could not be read. In both forms, the `sources` object names the settings level that each value comes from.